Don't count on zero data retention (ZDR) being active on a cloud platform, and don't shift eligible customers' Claude requests onto it, until you have been told it is on. On Amazon Bedrock, you might also have to opt in at AWS after accepting the Platform Zero Data Retention terms. On every cloud platform, there is a conversation to have before acceptance too, because access might need to be set up first. Both the early contact and the later confirmation go through your Anthropic account team.